**Troubleshooting: a Managed Agents session still has an old GitHub token (Ruby SDK)**

**Situation.** You replaced a GitHub token, and an existing Claude Managed Agents session was created with the previous one on its mounted repository.

**Where the value lives.** A repository is mounted as a session resource, one of the entries passed in `resources:` to `client.beta.sessions.create` (Managed Agents uses the Ruby SDK's beta namespace). The token is a field of that entry:

```ruby
{
  type: "github_repository",
  url: "https://github.com/org/repo",
  mount_path: "/workspace/repo",
  authorization_token: "ghp_your_github_token"
}
```

**Fix.** List the session's resources to get the resource ID, then update that resource. The resource ID is positional, and the session ID is given by keyword.

```ruby
listed = client.beta.sessions.resources.list(session.id)
repo_resource_id = listed.data.first.id

client.beta.sessions.resources.update(
  repo_resource_id,
  session_id: session.id,
  authorization_token: "ghp_your_new_github_token"
)
```

**If the session mounts several repositories.** A session can hold more than one `github_repository` entry, for instance `https://github.com/org/frontend` at `/workspace/frontend` and `https://github.com/org/backend` at `/workspace/backend`. Every entry has a `url`, `mount_path` and `authorization_token` of its own. The expression `listed.data.first.id` picks only the first listed resource, so go through `listed.data` and call `resources.update` with the ID of each repository resource whose token changed.

**If you were looking in the vault.** A vault attached through `vault_ids` holds the GitHub MCP credential, which is separate from the repository resource's `authorization_token`. Repository tokens are rotated through `client.beta.sessions.resources`.